The streaming tool runner in the Claude API TypeScript SDK, meaning the beta `client.beta.messages.toolRunner` called with `stream: true`, is read with one loop inside another. Each pass of the outer loop receives one runner iteration, which corresponds to one message. The inner loop walks through the stream events of that iteration, and that is where deltas such as `text_delta` are handled.

```typescript
for await (const messageStream of runner) {
  for await (const event of messageStream) {
    if (
      event.type === "content_block_delta" &&
      event.delta.type === "text_delta"
    ) {
      process.stdout.write(event.delta.text);
    }
  }
}
```